The internal-use limit on Enterprise Frontier Safeguards (EFS) restricts the beta to your own organization's use. It applies on Claude Platform on AWS by default. The single exception is approval from Anthropic for your company to offer EFS to your customers. Without that approval, having access to EFS doesn't allow you to extend it to the customers you serve.